**One goal, two mechanisms: staying on the model that replied**

Once a second Claude model has answered a request that the first model refused, the rest of the conversation should continue with that second model. Claude Platform meets this goal differently depending on where the fallback runs. On the server side, the mechanism is sticky routing. An application that falls back on the client side does not depend on that name or mechanism: client-side fallback holds later turns on the answering model by means of its fallback state.